**We've grown a lot, and now there are Claude API keys and other credentials scattered across teams. How do larger organizations keep this under control?**

A Key Management System (KMS) is the recommended tool at that stage. A KMS is a centralized solution for storing, accessing and managing secret keys, including Claude API keys. Its benefits are:

1. **Centralized security:** every secret lives in one secure, encrypted location.
2. **Access control:** fine-grained controls determine who can view or use specific keys.
3. **Audit trails:** access and changes to your secrets are tracked for compliance and security purposes.
4. **Key rotation:** keys are easy to rotate on a regular basis.
5. **Integration:** many KMS solutions, though not necessarily all, integrate with popular cloud platforms and development tools.